**Decision guide: which analytics resource to call in the Anthropic Rust SDK**

Organization analytics in the Anthropic Rust SDK are in beta and start from `client.beta().organization().analytics()`. Each resource below has a `list` method that sends a `GET` request, and awaiting it returns a `Page` of items. Choose by the kind of item you want back.

**If you want single-day activity summaries,** call `summaries().list(SummaryListParams)`. The endpoint is `GET /v1/organizations/analytics/summaries`, and the result is `Page<BetaAnalyticsSingleDayActivitySummary>`.

**If you want user activity,** call `users().list(UserListParams)`. It requests `GET /v1/organizations/analytics/users` and gives `Page<BetaAnalyticsUserActivity>`. Keep `analytics()` in the chain, because `client.beta().organization().users().list(...)` is a different method that requests `GET /v1/organizations/users` and returns `Page<BetaOrganizationUser>`.

**If you want usage items,** call `usage().list(UsageListParams)`, which maps to `GET /v1/organizations/analytics/usage` and returns `Page<BetaAnalyticsUsageItem>`.

**If you want project activity,** decide between two separate methods, both of which take `ProjectListParams`:

| Call after `analytics()` | Endpoint | Returns |
| --- | --- | --- |
| `apps().chat().projects().list(...)` | `GET /v1/organizations/analytics/apps/chat/projects` | `Page<BetaAnalyticsProjectActivity>` |
| `projects().list(...)` | `GET /v1/organizations/analytics/projects` | `Page<BetaAnalyticsSessionProjectActivity>` |

The parameter name does not tell the two project methods apart, but the return type does. Code that works with `BetaAnalyticsProjectActivity` needs the longer chain through `apps().chat()`, and code that works with `BetaAnalyticsSessionProjectActivity` needs the shorter one.